A finding such as "variable is not defined" is not reported on the first reviewer's word in Anthropic's code-review plugin. A separate subagent, given the issue along with the pull request's title and description, has to verify with high confidence that it is true in the code, and unvalidated findings are dropped. Bugs and logic issues go to Opus subagents, while CLAUDE.md violations go to sonnet agents that confirm the rule applies to that file and was broken. This parallel validation covers issues from bug agents 3 and 4 of `/code-review` in anthropics/claude-plugins-official.